**A key's short name is only the last segment**

The name typed when a Google Cloud KMS key is created, such as `claude-key`, is one part of what Claude needs. Adding the key in Claude for customer-managed encryption keys (CMEK) takes a path that also holds the project, location and key ring:

```text
projects/acme-prod/locations/us-east5/keyRings/claude-ring/cryptoKeys/claude-key
```

This path is the full resource name. To get it in the Google Cloud console, go to the key ring details page, open the **Actions** menu for the key, and click **Copy resource name**.